While connecting the university lab's Claude Desktop on third-party (3P) installs to their LLM gateway, a systems engineer copied a long address from the Okta admin screen and pasted it in as `issuer`. Sign-in now stops with `OIDC discovery failed (HTTP 404)`.

This error, and its sibling `OIDC discovery failed (HTTP 405)`, means the `issuer` value is not the issuer base URL. The most common slip is pasting the metadata URI, the address ending in `/.well-known/openid-configuration`, which doubles the path. The engineer checks the value and finds exactly that:

```
https://YOUR_ORG.okta.com/.well-known/openid-configuration
```

Removing the suffix fixes it, leaving `issuer` as:

```
https://YOUR_ORG.okta.com
```

A lab that uses an identity provider other than Okta sets `issuer` to that provider's equivalent base URL.